**Q: Started a plugin entry for Anthropic's directory, never submitted it. How do I get rid of it?**

Select **Delete draft**. Open the developer portal at claude.ai/directory/manage, pick the plugin under **Submissions**, and choose that control on its page. The draft then leaves your list.

**Delete draft** is only for a plugin you haven't submitted yet. Once a submission is in review and has never been published, the control you see is **Withdraw submission**, and once the plugin is live in the directory it is **Delist plugin**.